A freelance translator is working through a long book with Claude, one chapter at a time, and each new session starts without the decisions made in the last one. She wants something that carries knowledge from one session into the next.

The Kemory Plugin, listed on the Claude marketplace, addresses this need. Its listing describes it as "Persistent cross-session memory via Kemory: hooks that keep recall quality improving, a skill for using memory well, and opt-in session capture." Hooks are pieces that run at set moments, such as when a session starts or after a tool call. The skill gives guidance on storing and recalling memories. Session capture is opt-in, so it applies only if she chooses it. To get the plugin, she uses the "Add to Claude" link on its marketplace page.